Putting one-tap chat, camera and microphone buttons for Claude on an Android home screen begins with pressing and holding a blank spot on that screen. Next, tap "Widgets", locate "Claude" and tap it. Drag the item to the spot where it should sit, then let go to set it down. What now appears there is the Claude Android widget, which works on Android 8.0 Oreo or later.